A JSON Schema dict passed to `@tool` in the Python Claude Agent SDK can describe a parameter that is both optional and limited to a range. In the schema below, `latitude` and `longitude` are required numbers. The `hours` property is an integer with a `minimum` of 1 and a `maximum` of 24, and because it is absent from `required`, Claude can omit it when calling the tool.

```python
{
    "type": "object",
    "properties": {
        "latitude": {"type": "number"},
        "longitude": {"type": "number"},
        "hours": {
            "type": "integer",
            "minimum": 1,
            "maximum": 24,
            "description": "How many hours of forecast to return",
        },
    },
    "required": ["latitude", "longitude"],
}
```